**The `bedrock`, `vertex` and `aiohttp` extras in `anthropic` 1.x**

`anthropic[bedrock]`, `anthropic[vertex]` and `anthropic[aiohttp]` are the optional installation extras of the `anthropic` Python SDK for the Claude API, and all three keep their names in version 1.x. A requirement that used one of them under 0.x keeps the bracketed part and changes only its version specifier, for example:

```
anthropic[bedrock]>=1,<2
```

Pydantic support also carries over: both Pydantic v1 and Pydantic v2 remain supported in 1.x.